`report-pack`, the skill in Anthropic's Small Business plugin that delivers an owner's recurring report on a schedule, also covers owners who have no connectors (linked data tools) at all. For them, the CSV path is the pack. The skill tells Claude to ask once for the CSV export, run the identical report from that file, and keep the delivery cadence.